# The configuration file behind the claude-cookbooks summarization evaluation

The summarization guide in Anthropic's claude-cookbooks repository (`capabilities/summarization`) explores Claude's ability to summarize and synthesize information from multiple sources. It has three parts: the main tutorial notebook `guide.ipynb`, a `data/` folder with files for examples and testing, and an `evaluation/` folder of scripts built on the Promptfoo evaluation tool.

Within `evaluation/`, the file `promptfooconfig.yaml` is what the README calls "the heart of our evaluation setup." It defines four sections: prompts, providers, tests and output.

**Prompts** are not written inline. The configuration imports them from a separate file, `prompts.py`.

**Providers** are where different Claude versions and their settings are configured. Listing several entries here makes it possible to test across multiple models, or to vary parameters such as `max_tokens` or effort settings.

**Tests** specify the inputs and expected outputs for the evaluations. Promptfoo test cases can be defined directly in `promptfooconfig.yaml`, but this example imports them from `tests.yaml`.

**Output** sets the format and location of the evaluation results, and Promptfoo supports various output formats.

This layout tells a reader where to look. The wording of a prompt lives in `prompts.py`, the inputs and expected outputs of a test case live in `tests.yaml`, and the choice of Claude version and its parameters lives in the providers section of `promptfooconfig.yaml`.